**Ruby thread reply stopped before finishing. How do I continue it?**

In the Anthropic Ruby SDK, a message thread (the beta feature that stores a conversation on the server) can return a reply that stops before it is complete when `resumption` is enabled and you use the `resumption-2026-10-08` beta. To pick it up, call `send_message` with no messages:

```ruby
rest = thread.send_message
```

The procedure differs when the stop happened inside a tool loop. If a runner created by `thread.tool_runner` stopped at that point, call `thread.tool_runner` again instead of `send_message`. Any `add_tools` and `remove_tools` calls you made on the old runner have to be repeated on the new one.